# Four mistaken beliefs about `ant` CLI profiles

A profile in the `ant` CLI (the command-line tool for the Claude API) holds the settings and credentials for a sign-in. These beliefs about profiles are wrong, each for a specific reason.

**"Profile state can only be changed by signing in."** The `ant profile` subcommands work on it directly. `list` and `get` inspect the state, and `set` writes to it.

**"A new `workspace_id` moves my token."** Consider this command:

```bash
ant profile set workspace_id wrkspc_01... --profile other-ws
```

It stores the workspace ID in the config for `other-ws`. A token issued earlier keeps its original workspace until you run `ant auth login` under `other-ws` again.

**"URLs can only come from flags and environment variables."** A profile has two URL settings that `ant profile set` can write: `base_url` and `console_url`. With the latest version of `ant`, and unless you pipe a key or token to the command, a request made with `--profile` ignores `ANTHROPIC_BASE_URL`. It goes to `--base-url` if you pass that flag, otherwise to the profile's `base_url`, and to `https://api.anthropic.com` if the profile has none.

**"A signed-in profile is the way to authenticate a container."** Interactive sign-in is intended for local development and scripts on your own machine. Containers, servers and CI pipelines run without a person at a browser, and Workload Identity Federation is the option for those workloads.